`ver` is the claim that reports a Microsoft Entra token's version, and decoding a sample token to read it shows what an Azure workload presents to Anthropic under Workload Identity Federation. The version comes from the app registration that represents the Claude API audience. With `api.requestedAccessTokenVersion: 2` set on that registration, Entra issues v2.0 tokens. When `requestedAccessTokenVersion` is left unset, which can be the case for an existing registration that you reuse, Entra issues v1.0 tokens and `ver` reads `1.0`.